The product lead for a language-tutoring app is filling in a comparison chart for its lesson-planning agent. One column is headed "their servers" and the other "our servers", and she has left two rows blank: how long past runs are kept, and what compliance coverage applies.

Both rows take the same entry in both columns. In Claude Managed Agents (beta), running tools in a cloud environment (secured by Anthropic) or a self-hosted sandbox (secured by you) changes neither the compliance coverage of Managed Agents nor how long it keeps session history. Sessions are stateful resources, and transcripts persist until you delete them. To retain less, store the events you want in your own logs and delete sessions you no longer need.

One eligibility detail belongs in a footnote: Managed Agents is not eligible for zero data retention (ZDR), except self-hosted Managed Agents under Legacy ZDR.